A solo developer making a recipe app has watched components get built first and styled later, and he wants the look and the screens decided before any of them exist. The designer agent in Harness Loop by Thinh Le, a Claude marketplace plugin, is the role for that. It owns stage 1 of the plugin's five-stage process and is used for UI design before any interface component is built. According to the listing, its work covers the visual system, tokens, and named screens with their states, so his recipe list and recipe detail screens would each be named and have their states laid out. The listing also says the designer renders and checks its own designs. He uses it first, ahead of the stages owned by the architect, builder, reviewer and verifier agents.